**Reading the availability lists for on-demand compaction**

Support for on-demand compaction, the beta in which a Messages API request with the `compaction` parameter returns a summary block, depends on both the model and the platform. The Claude API's list makes a useful baseline, since the three AWS lists can each be described by what they omit from it.

On the Claude API, the beta covers Claude Opus 5.6, 5.5, 5, 4.8, 4.7 and 4.6; Claude Sonnet 5.6, 5.5, 5 and 4.6; Claude Haiku 5.5; Claude Fable 5.2, 5.1 and 5; and Claude Mythos 5.2, 5.1, 5 and Mythos Preview.

Amazon Bedrock (bedrock-runtime) comes closest. It lists all of those Opus, Sonnet, Haiku and Fable models, but among Mythos models only 5.2 and 5.1. Access there is through the InvokeModel API, and the beta, `compact-2026-09-04`, is sent in the request body.

Claude Platform on AWS also matches the baseline for Opus, Sonnet, Haiku and Fable on its Messages API. It differs in one family: no Claude Mythos model appears.

The Messages API on Amazon Bedrock has the shortest of these four lists: Claude Opus 5.5, 5, 4.8 and 4.7; Claude Sonnet 5.5 and 5; Claude Haiku 5.5; Claude Fable 5.1 and 5; and Claude Mythos 5.1 and 5. It omits Fable 5.2, Mythos 5.2, Opus 5.6, Opus 4.6, Sonnet 5.6 and Sonnet 4.6.

The two Bedrock entries are not nested. Claude Mythos 5 is listed for Bedrock's Messages API and not for bedrock-runtime, while Claude Mythos 5.2 is the reverse.